Once a developer submits a server description or other metadata to the official registry of Model Context Protocol (MCP) servers, the release of that data to the public domain cannot be taken back, never expires and applies everywhere in the world. Moral rights in the contribution are given up as far as the law allows. Only someone who holds the copyright, or has the owners' permission, may make such a submission. These are the conditions of the CC0 1.0 Universal dedication in the Terms of Service of the official MCP Registry (in preview).